**New to this. Our KMS rotates keys every few months. Should I coordinate those dates with Anthropic or re-register the key in the Claude Console each time?**

Neither. For customer-managed encryption keys (CMEK), rotation means generating new key material within the same key, and it happens in your key management service (KMS) on whatever schedule you choose. Claude needs no action from you, and there's nothing to undo afterward. One thing to maintain on your side: keep the earlier key versions enabled. Also distinguish rotation from moving to an entirely different key, which a workspace or organization can't do once a key is attached.